From an airport lounge, a real estate agent named Carla asks Claude on her phone to pull a listing sheet from a folder on her home computer, and it can't get there. She had quit the desktop app before leaving. In Claude Cowork, three features work from web and mobile only by going through Claude Desktop: local file access, browser use, and computer use. The app has to be open on her computer for them to function. Browser use has one exception. Claude in Chrome can work while the desktop app is closed, whereas the built-in browser requires it to be open. Next trip, Carla should leave Claude Desktop running at home if she wants those files reachable from her phone.